Enterprise Frontier Safeguards (EFS) setup in an existing linked workspace, meaning one already tied to a customer's user profile, runs through the Claude Admin API with a credential that can attach storage. It isn't available if the workspace is on Legacy zero data retention (Legacy ZDR). The steps are:

1. Check what turning on EFS changes. If the workspace carries traffic, also check when and where Access Transparency turns on.
2. Attach the bucket, turning off Anthropic Human Review in the same request.
3. Attach the key if the customer uses one, and send no requests until then.